Start with the way in: is Claude Code being reached through Claude Enterprise, or with a pay-as-you-go API key from a Commercial organization? Enterprise access points to a dedicated offering that Anthropic has to enable for the organization, named ZDR for Claude Code on Claude Enterprise (ZDR is zero data retention). A pay-as-you-go key points elsewhere. Its coverage depends on whether the Commercial organization holds the Claude API's Legacy ZDR arrangement, and without one the API key route gives no ZDR coverage.